**Q: I removed some chats with the Compliance API, yet a Claude Docs document from one of them is still around. Did the delete fail?**

A leftover document doesn't mean failure. Claude Docs documents are code artifacts, and deleting a chat leaves its code artifacts in place while removing its other artifacts. The scope you used on your Enterprise Admin API key, `delete:compliance_user_data`, does allow deleting code artifacts, so delete the document itself if you want it gone. In full, the scope deletes chats, files, projects, project documents, and code artifacts. It works only while the Compliance API is on, and it doesn't cover read endpoints.